Under `auto`, one of the permission policies of Claude Managed Agents, an agent's tool call can be held until the application approves or rejects it. The reply comes from the loop that reads the session's event stream. Two rules govern that reply. If the run has no person watching it, the loop sends `deny`. Whatever the circumstances, the loop should not be written to send `allow` for each and every call that pauses.